# The Sign Command of the PDF Viewer Plugin

The PDF Viewer plugin, published in Anthropic's GitHub repository anthropics/knowledge-work-plugins, lets a person view, annotate and sign PDFs in a live interactive viewer. One of its four commands, `/pdf-viewer:sign`, adds a visual signature or a set of initials to a document. It does this with an image annotation, which is a picture laid on top of a page. The command's argument hint names two inputs, the document and the picture:

```
[path-or-url] [signature-image-path]
```

What the command produces is an image of a signature and nothing more. Its disclaimer says that the result is not a certified or cryptographic digital signature, and it directs anyone who needs a legally binding e-signature to a dedicated signing service.

Since the picture is the signature, the workflow starts by obtaining it. The command instructs Claude to ask the user for a local file path to a PNG or JPG that shows their signature or initials. A user who has no such file is not at a dead end: Claude is told to suggest that they create one and save it to a known path.

Signing is often one part of completing a form. The plugin has a separate command, `/pdf-viewer:fill-form`, which fills PDF form fields interactively, and the tips for `/pdf-viewer:sign` suggest pairing the two for complete form workflows. In that pairing, `/pdf-viewer:fill-form` handles the fields and `/pdf-viewer:sign` supplies the signature or initials image.